A 36% gap is easier to explain when it can be traced to a tool-change time that someone guessed. Claude for Manufacturing makes that tracing possible by naming any assumed figure that accounts for a variance. Confidence does not upgrade a number: a ballpark from an estimator goes into the plant profile as `assumed`, not `measured`. One of those two labels accompanies each setup and tool-change figure under `### Machining data`, where it is called the figure's basis.